**Workflows in the Claude for Financial Advisors plugin**

The Claude for Financial Advisors plugin tailors Claude to the workflows of financial advisors. Anthropic's examples include client onboarding, meeting preparation and follow-up, portfolio reviews, proposals and compliance reviews. The workflows are described as ready to run. Review steps and audit trails are built in, so the work includes points for review and a record of what was done.